**Q: I was browsing Anthropic's bio-research plugin and found something called a Field Classification Guide. What is it for?**

It helps you decide where each piece of instrument data belongs when you map raw instrument output to the Allotrope Simple Model (ASM) structure. ASM arranges data as nested documents, and the guide classifies fields into the correct document location. A serial number, for instance, goes in `device-system-document`, while an absorbance reading goes in `measurement-document`.

The guide is a reference file of the instrument-data-to-allotrope skill, part of the bio-research plugin in the GitHub repository anthropics/knowledge-work-plugins. Its path is `bio-research/skills/instrument-data-to-allotrope/references/field_classification_guide.md`. It lays out the ASM document hierarchy, then covers categories of fields with ASM field names, example values and placement rules.